**Glossary: data review and storage terms on Claude Platform**

**Anthropic Human Review.** The step in which a small, specialized team of approved Anthropic reviewers can examine what automated safety monitoring has found in a workspace's prompts and responses. New workspaces on Anthropic-managed storage have it on by default.

**Enterprise Data Controls.** A beta offering on Claude Platform that allows an organization to turn off Anthropic Human Review on Anthropic-managed storage. It is provided under the organization's agreement with Anthropic, such as the Internal use only terms, the Commercial Terms of Service, and the Service Specific Terms.

**Enterprise Frontier Safeguards (EFS).** The offering through which an organization brings its own storage and carries out its own review. Anthropic Human Review is always off in an EFS workspace. An eligible enterprise organization on Claude Platform obtains both EFS and Enterprise Data Controls by accepting the terms on the Programs page of the Claude Console.

**Safety Case.** What the organization's own team receives for review in a workspace configured for EFS. The customer's team does this review in place of Anthropic's team.

**Customer-owned storage.** A bucket that belongs to the organization, for example an Amazon S3 bucket. Anthropic's systems still reach it: they write the organization's Sealed Safety Data into the bucket, then read that data back in order to run automated safety monitoring.

**Access Transparency.** The record an organization gets whenever a person at Anthropic views its data. Its scope is limited, since it does not extend to every piece of data in the organization.